Beyond monitoring, the Claude Code Analytics API serves two reporting purposes. The first is custom reporting: an organization exports its daily Claude Code metrics and builds executive dashboards or reports for management teams from them. The second is usage justification: the same metrics can be presented internally to support Claude Code adoption and to argue for expanding it. The API is part of the Admin API and needs Admin API credentials.